The MCP server is where argument substitution happens for MCP (Model Context Protocol) prompts. A client requests a prompt by name and passes a dictionary of argument values, for example through a Python `get_prompt` method. The server then generates the complete prompt, with those values placed in the appropriate spots, and the client receives the finished messages.

```python
result = await self.session().get_prompt(prompt_name, args)
```